Tomás manages field technicians whose shifts never line up, so a live class on Claude Cowork would miss half of them. He is drafting the email that announces the launch and wants it to point somewhere useful.

Anthropic courses suit a team like his because they are self-paced, and each person can take them on their own time. Claude Academy recommends sending the course catalog along with the Cowork launch announcement, which gives everyone a place to keep learning after the first day.

In practice, Tomás goes to the "Set up and govern Cowork" page on Claude Academy, finds "Share Anthropic courses" under "Train your team," opens "Browse courses," and includes the catalog in his announcement email. A technician on the night shift can then work through a course whenever the schedule allows.